A legal operations manager is customizing her team's legal plugins and wants the visual summaries of contract reviews to look impressive, with gradients and custom panels, before the general counsel sees them. She asks a colleague whether there is a standard she should follow.

There is one. In Anthropic's claude-for-legal GitHub repository, the file `references/dashboard-template.md` is the dashboard template, and the "Dashboard offer" guardrail references it. Its opening instruction points away from her plan: "Keep dashboards simple and consistent — the value is speed of comprehension, not visual polish."

The measure of a Claude for Legal dashboard is therefore how quickly a reader grasps what it shows. She should start from that file, keep each dashboard simple, and keep it consistent with the others instead of investing in decoration.